Since August 7, 2026, Claude Code users on four plans (Pro, Max, Ultra, and Team) have not been charged by Anthropic for what it calls classifier overhead. The term refers to the small number of additional tokens spent on every tool call when a classifier screens that call for harmful actions. That screening is the mechanism behind Claude Code's auto mode.